**Q: My tool computes a dict in one case and a number in another. Can I return those as they are with the Claude SDK tool runner?**

Encode them as strings first. In the tool runner (the beta SDK helper that runs tools when Claude calls them), structured data such as a JSON object or a number is converted to a string before the tool returns it. That string then becomes one text content block.

Return statements in Python:

```python
return json.dumps({"temperature": "20°C", "condition": "Sunny"})  # object
return str(a + b)  # number
```

The TypeScript equivalents:

```typescript
return JSON.stringify({ temperature: "20°C", condition: "Sunny" }); // object
return String(input.a + input.b); // number
```